The 14-day period for a change to a live Sign in with Claude OAuth app (beta) is how long the change can go unapproved before sign-in is limited. If Anthropic hasn't approved the change after 14 days, only test users can sign in. Anthropic declining the change produces the same limit. Saving another change doesn't restart the count.